**Q: A user cleared out a pile of files in Claude Desktop's workspace VM and the laptop's free space didn't budge. How much storage should I plan for?**

Plan for the whole amount that you set in `workspaceVmDiskSizeGB`, the third-party deployment key for the size (10 to 100 GB) of each user's disk for Claude's working files. Count that full size on the devices and in your backups too. What your user saw can happen: removing files doesn't necessarily return space to the device. On Windows, when less than 20 GB is free, restarting Claude a few times can release it. Once free space falls under 5 GB, the app may clear the caches of idle tasks along with old temporary files.